Agent skills are unavailable in the NVIDIA OpenShell demo of anthropics/claude-quickstarts: an agent that has skills runs without them. The sandbox policy contains no route for the skills API, so the worker logs the failed download and carries on. Adding a route may not solve it, because the neighboring `docker-memory/` demo found that the skills API refuses the session token. The README's advice is to bake the skill files into the image.